**Q: SearchFit SEO plugin: what can it actually do?**

According to its Claude marketplace listing, the SearchFit SEO plugin handles seven kinds of search optimization work. It can audit any website for technical and on-page SEO issues, plan a content strategy, and generate schema markup in JSON-LD, a structured-data format. It can also cluster keywords by intent, detect broken links, optimize internal linking (the links between pages of one site), and track AI visibility. The listing says all of this happens "without leaving your editor", since the plugin brings these tasks into Claude Code.